An accountant learning to code is filling in the settings file for Anthropic's SEC filings workshop. One setting is clearly a key, but she does not know what the second one is or whether it works like a password. In the Research Desk app, from the anthropics/cwc-workshops repository, the step looks like this:

```bash
cp .env.example .env.local        # set ANTHROPIC_API_KEY and EDGAR_IDENTITY
```

`EDGAR_IDENTITY` is not a secret. It is the contact string that the SEC requires on automated requests, and it matters here because the app's Claude Managed Agents read SEC filings with the `edgartools` library. The value is baked into the agents' instructions at provision time, which is the one-time **Setup → Provision the desk** step. The quickstart has her set it in `.env.local` before starting the app and provisioning.